Tomas, a deal lead, reads an issues list drawn from a folder of customer contracts and notices that a small agreement he remembers is never mentioned. He asks whether every contract was read.

It may not have been, and that is by design. Diligence issue extraction in the Corporate Counsel Plugin (corporate-legal) of Anthropic's claude-for-legal repository reads documents from the virtual data room and pulls out issues in the team's house format:

```
/corporate-legal:diligence-issue-extraction [folder]
```

The extraction applies materiality thresholds, which set what is significant enough to review. If the threshold says top N by value, meaning only a set number of the highest-value documents, the skill does not read every document. An agreement that falls outside that top group can therefore go unread, so Tomas should check which threshold applies before treating its absence from the list as a clean result.